**Which roles can create or remove memory stores on Google Cloud?**

*I'm assigning IAM roles for Claude Models on Google Cloud (Anthropic managed). What permissions exist for memory stores, and who has them?*

Memory stores have six permissions:

- `memoryStores.create` for `POST /v1/memory_stores`
- `memoryStores.get` for reading a store and its contents
- `memoryStores.list` for `GET /v1/memory_stores`
- `memoryStores.update` for changing a store and its memories
- `memoryStores.archive` for `POST /v1/memory_stores/{memory_store_id}/archive`
- `memoryStores.delete` for `DELETE /v1/memory_stores/{memory_store_id}`

Among the predefined roles, `roles/claude.user` and `roles/claude.admin` each carry the full set. The read-only role, `roles/claude.viewer`, gets just `get` and `list`, so it cannot create, update, archive or delete a store. Calling a route without its permission returns HTTP 403 from Google Cloud.